**One policy must permit zero, another must stay off the project**

Google Cloud organizations that set rules on soft delete or retention have two checks to make for Enterprise Frontier Safeguards (EFS), a beta offering whose customer-owned storage keeps Sealed Safety Data in your own bucket. The project holding that bucket has to be outside the reach of the retention policy, `constraints/storage.retentionPolicySeconds`. Separately, 0 has to be among the permitted values of the soft delete policy, `constraints/storage.softDeletePolicySeconds`.